**Q: I'm new to all this and putting together a short timeline for my manager. How does Anthropic sum up the path from Claude to Claude Cowork?**

Anthropic's Claude Cowork deployment guide, "Deploying Claude across your organization," summarizes the evolution of AI at work in three stages, each with a year, a product and a description of what it enables.

The first is Claude in 2023: "Collaborate with Claude. Ask questions, get answers." The second is Claude Code in 2025: "Build with Claude. Accelerate development cycles and ship faster." The third is Claude Cowork in 2026: "Delegate to Claude. Connects to your desktop and files for end-to-end task completion."